**Museum kiosk: quick answers, no visible reasoning**

Visitors at a natural history museum type questions into a kiosk and walk off if the answer is slow. The developer has two wishes: shorter waits, and no model reasoning on the screen. She tried to get both by sending `thinking: {"type": "disabled"}`, and the Claude API returned a 400 `invalid_request_error`, because her Claude model has thinking always on.

The two wishes have separate answers. For latency or cost, she omits the `thinking` field and lowers the effort level through `output_config.effort`. The value `low` minimizes thinking:

```json
{
  "output_config": {"effort": "low"}
}
```

For the display, she has nothing to change. Claude models with thinking always on leave out the thinking text by default, so she can drop the filter she had planned to write for hiding it.